To work out which installation preference a member gets for a plugin in a Claude Enterprise organization marketplace, start with the member's group. If the group has its own setting for the plugin, that wins. If not, the organization-wide preference applies, since groups inherit it by default, and the marketplace default comes last. The group's own setting is called a group-level override, and it affects only that group's members.